After a yoga-studio scheduling company decided to pay for Claude through AWS, its developer changed the endpoint, kept the old secret from platform.claude.com, and watched the class-description feature stop working.

The old secret is a first-party API key. Keys created in the standard Claude Console at platform.claude.com don't work with the Claude Platform on AWS endpoint. For Claude Platform on AWS, API keys are managed in the AWS Console instead of the Claude Console. The developer opens **Claude Platform on AWS → API keys** in the AWS Console, clicks **Generate a key**, and copies the key value. The SDK client takes it from the `ANTHROPIC_AWS_API_KEY` environment variable. The principal using the key needs the IAM permissions required for SigV4-signed requests, including two STS actions, along with `aws-external-anthropic:CallWithBearerToken`.